**My co-founder and I want customers to depend on our product more deeply, but we honestly don't know where to begin. What does Anthropic's startup guide say to do first?**

Map your customers before building anything. Anthropic's Founder's Playbook says the first step in creating workflow lock-in, which makes a product harder to leave, is asking Claude to map your current customer base by integration depth. For each customer segment, you identify two things: the workflows they've built on top of your product and the integrations they depend on.

The resulting map shows where the product is already sticking and where it needs to go deeper. This advice appears in the Scale stage chapter of the guide, whose full title is "The Founder's Playbook: Building an AI-Native Startup."